A night-shift supervisor runs a crew that starts on one date and finishes on the next. She wants to know where, during setup, she gets to say which day their output belongs to.

That comes up in group 4 of the onboarding interview in Anthropic's Claude for Manufacturing plugin, called time configuration and detailed in its own file, `time-config.md`. The group covers five things:

- per-source time zones
- the shift pattern
- the production-day boundary
- cross-midnight attribution
- the definition of planned production time

An offset self-check follows, which is why the interview describes this group as asked, then tested. Her question falls under the production-day boundary and cross-midnight attribution. Time configuration is site-scoped, so a company with several plants is asked about it per site. Like every group, it can be deferred onto the gaps list.